Administrator Rafael wants his team's sessions to stop reading Anthropic's blog pages, which the self-hosted Agent Proxy allows by default. He adds `claude.com` as a blocked domain in a Claude Tag bundle, and soon someone reports that `claude.com/docs` is unreachable too.

The block did what it was told. A blocked domain in a bundle overrides the default allowance in sessions that the bundle applies to, and an entry for `claude.com` without a path pattern blocks every path on that host. To block just the blog, Rafael gives the entry a path pattern.

A second check matters when an organization has several bundles. If another bundle allows the same host, Rafael needs to confirm which entry takes precedence before relying on the block.